**Q: I'm porting the Chat SDK × Claude Managed Agents quickstart to Discord. I can keep awaiting each turn and reuse the thread ID as the session ID, like the web version does, right?**

Neither habit carries over. Discord, Slack, Teams, Telegram and WhatsApp are webhook surfaces, where the handler must ack in seconds and post the answer later. Turns are therefore dispatched fire-and-forget instead of awaited, which is the reverse of the web adapter, where the handler is awaited and fire-and-forget breaks.

The web shortcut of using the conversation ID as the Managed Agents session ID doesn't travel either. Your handler must create a session for each new platform thread and keep the mapping. The project's `skill.md` has porting notes under "Two held streams".